**Profile: Andy Reed, a Content Designer Working in Brex's Codebase**

Andy Reed, Senior Content Designer at the finance platform Brex, spoke with Anthropic for an article dated October 30, 2025, about his use of Claude Code, Anthropic's agentic coding solution. "I don't know how I would have gotten even half my work done in the past month without Claude Code," he said.

The first change was independence on small edits. Updating a simple string of text used to mean filing a ticket and waiting for an engineer. With Claude Code, Reed made pull requests (PRs, proposed code changes) directly.

A larger project followed. Integrating comprehensive content guidelines into every component of Brex's design system had sat on the backlog indefinitely, and Reed estimated the manual effort at "probably weeks if not months." He finished in a few days, pulling guidelines from internal style guides, accessibility standards and external best practices. Engineers and designers then had the guidance embedded in their tools, which removed constant cross-referencing and reduced errors before they happened.

Reed also built tools of his own, including a Figma plugin that automatically reviews designs against Brex's standards. "It feels like I have the world's best intern," he said.

Design meetings changed as well. Brex's complex monorepo, built with Kotlin and Bazel, had always made it hard to see how systems connect, and Claude Code became an "oracle" for questions about what the code does. The article called this role as an organizational knowledge repository perhaps the most significant unexpected benefit. Reed recalled meetings where "nobody really understands how the sausage was made," and added: "Now I've got the oracle sitting on my other monitor."